The `resources` object in `claude-lock.json` is keyed by file path, with one entry per Claude API resource that `ant apply` (`ant` CLI 1.30.0 or later) created:

```json
"resources": {
  "./agents/summarizer.md": {
    "kind": "agent",
    "id": "agent_011CYm1BLqPXpQRk5khsSXrs",
    "version": "1",
    "hash": "d23251c8d99b3613a64f3f8d87f5fad4",
    "stamp": "1"
  }
}
```

The `id` value is the agent's ID, which you read when you want to start a session. Beside it are `kind`, `version`, `hash` and `stamp`.